**Decision guide: should this bid go ahead?**

The go/no-go reference of the grant-rfp-writer skill, part of Anthropic's Small Business plugin (repository anthropics/knowledge-work-plugins), runs five checks before any grant or RFP writing starts. The fastest bid-killer comes first: eligibility, then mandatory qualifications, compliance mechanics, capacity to deliver, and finally fit and odds.

**Stop at the first check if any one of these fails:**
- The organization's entity type is not among those named.
- SAM.gov is not active and unexpired, the UEI is not issued, or state charity registration is not current.
- The solicitation is set aside for a certification the organization lacks: 8(a), HUBZone, WOSB, SDVOSB or small business.
- The organization is not under the size standard for the stated NAICS code.
- A geographic limit excludes it.
- The program bars current or recent grantees and the organization is one.

**Weigh fit and odds only if all four earlier checks passed:**
- Is there an incumbent, and is the customer happy? A recompete, meaning a new competition for work someone already holds, is usually a no when the customer is satisfied with the incumbent.
- How much of the scope is core work, and how much is a stretch?
- How crowded is the field? Set-aside pools are smaller, while open competitions can draw hundreds.
- How many hours will preparation take, honestly counted?
- Is the award large enough for the effort? A USD 40k grant with a 60-page application and quarterly reporting may not be worth it.

**Then set cost to bid against realistic probability.** The reference argues that over-bidding costs small organizations more than under-bidding does, because each evening given to a 5% chance is taken from a 40% one.